Lucía, a technical writer, opens the main file of a setup guide for @Claude expecting pages of explanation. She finds a short introduction and a table, and wonders where the real content lives.

The file is `SKILL.md` of the `config-guide` skill, in the `claude-tag-troubleshoot` plugin, and it is an index by design. It instructs Claude to read the reference file relevant to whatever topic the user is asking about. Each reference file is described as short and self-contained.

There are five of them, all in the same directory as `SKILL.md`:

```
agents-and-scopes.md
identity-profiles.md
connections-and-presets.md
github-and-instructions.md
best-practices.md
```

The table in `SKILL.md` maps topics to these names. To find the detail on configuring @Claude, the agent that answers when tagged in chat, Lucía picks the matching row and opens that file.